**Why would sandboxed commands in Claude Code 2.1.341 stop finding my SSH login?**

That release changed sandboxed commands so that, by default, they no longer read saved SSH, cloud and similar logins. Allow a single login with `sandbox.filesystem.allowRead`, or allow all of them by setting `sandbox.credentials.preset` to `"none"`.

Claude Desktop was treated differently in 2.1.341. Hiding saved logins was paused there, except with telemetry off, or on third-party providers where Claude Code's own settings turn on the sandbox. Desktop admins who want to keep access set `sandbox.credentials.preset` to `"none"` in managed settings. That step carries a warning: without `parentSettingsBehavior: "merge"`, any setting there turns the sandbox off.